**First time operating self-hosted Claude Managed Agents with Docker Compose. Can I check whether any agent-written workflow scripts are still going in the background?**

Yes. Those background executions are workflow runs, part of dynamic workflows (beta), and the server can list the open ones. Change to the directory that holds `docker-compose.yml` and run:

```bash
docker compose exec cma-server sh -ec '
  case "$(uname -m)" in x86_64) plat=linux_amd64 ;; aarch64) plat=linux_arm64 ;; esac
  exec "/opt/cma-server/bin/$plat/cma-server" sched -config /etc/cma-server/config.yaml runs'
```

The `case` line selects the binary directory for the machine's architecture: `linux_amd64` for `x86_64` and `linux_arm64` for `aarch64`. Use the listing to find each run's session ID and run ID, which you need in order to end a particular run.